Running a crew of Claude agents against pull requests in GitHub Actions takes five jobs: crew, write, recount, dismiss and queue. All five live in one workflow file, `review.yml`, which ships with the pull request review crew (`pr-review-crew/` in the GitHub repository anthropics/claude-quickstarts). A scratch repository is the place to start, according to the advice in the crew's CI README.